`medium` and `high` are the two default effort levels to remember among recent Claude API models: Claude Opus 5.5, Claude Opus 5.6 and Claude Sonnet 5.6 start at `medium`, while Claude Opus 5 starts at `high`. A developer who wants more or less thinking from the first three models, where thinking cannot be turned off, changes the depth through `output_config.effort`. In the Python SDK it looks like this:

```python
response = client.messages.create(
    model="claude-opus-5-6",
    max_tokens=16000,
    output_config={"effort": "low"},  # default on this model is medium
    messages=[{"role": "user", "content": "Name the capital of Peru."}]
)
```